**Server and client tool calls in one Claude Opus 5.6 response**

Tool calls on Claude Opus 5.6 combine server tools and client tools in the same response more often than on Claude Opus 5.5. This is a behavior difference, so it can affect an application even when the API returns no error. If your application uses both kinds of tool, check your tool loop, the code that processes the model's tool calls, to confirm that it handles responses containing both.